The skill chain for in-meeting Zoom Apps in the partner-built Zoom plugin for Claude (anthropics/knowledge-work-plugins) is the ordered sequence of plugin skills for building such apps. It runs from `zoom-apps-sdk`, the primary skill, to `oauth` for authentication, and then to `zoom-rest-api` for server-side API calls. Only the last of the three is marked optional.

```
zoom-apps-sdk  -->  oauth  -->  zoom-rest-api (optional)
```